Two agents at a bike-repair chain share the same saved notes, yet one files parts orders in them and the other only consults them. Diego, who maintains the setup, wants to see what each agent has been told about using those notes.

With the Anthropic Terraform provider, he reads the `anthropic_beta_deployments` data source, which lists Claude Managed Agents deployments. A memory store attached to a deployment appears as `items.resources.memory_store`, and its read-only `instructions` string holds per-attachment guidance for the agent on how to use this store. That text is rendered into the memory section of the system prompt and has a maximum of 4096 characters.

Because the guidance belongs to the attachment, two deployments that mount the same store can carry different `instructions`. Diego compares the strings side by side, and any rewrite he drafts stays within 4096 characters.